**The shape of `reply_mode` in the Claude Tag API**

`reply_mode` takes an object whose `type` names how Claude participates in a Slack channel: `automatic`, `mention_only`, `always_awake` or `thread`. A well-formed channel update in the Claude Tag API (beta, Claude Enterprise organizations only) looks like this:

```json
{"settings": {"reply_mode": {"type": "mention_only"}}}
```

A string, an object with no `type`, or an object with an unknown `type` returns `400`, whether the request targets a channel or a workspace.